**Q: We call several Claude models from one workspace. Can I switch on Enterprise Frontier Safeguards just for the ones that require data retention and leave the rest alone?**

Not within a single workspace. On Claude Platform, Enterprise Frontier Safeguards (EFS), the beta Zero Data Retention offering built on customer-owned storage, is a workspace-level setting. Once you enable it, every request to every model in that workspace falls under EFS, even requests to models with no data retention requirement.

To split your traffic, use separate workspaces: for example, one with EFS and one without. Then pick the workspace for each request by API key or by workspace ID, sending only the traffic you want covered to the EFS one.